**Q: Quick way to pull just the reply text out of a Claude response in Python?**

A Messages API response holds a list of content blocks in `response.content`, and a response can include tool call blocks as well as text. The Claude Cookbook Pydantic tool use recipe (April 12, 2024, Anthropic Python SDK) extracts Claude's final text with one expression:

```python
final_response = next(
    (block.text for block in response.content if hasattr(block, "text")),
    None,
)
```

The generator keeps only blocks that have a `text` attribute, and `next` returns the text of the first one. If no block has text, the result is `None`. Because it stops at the first match, any later text blocks are left out. The recipe's chatbot function prints this value and returns it.